**Effort level gone, tools intact: how that happens**

After a summary, a `claude-sonnet-5-6` agent can lose the per-message effort level and text instruction it was given mid-conversation while still holding its adjusted tools. Claude API compaction (beta header `compact-2026-09-04`) summarizes `role: "system"` entries in `messages` like any other turn in range, which ends their instructions and effort levels. Tool changes have a way through: the block lists them in `tool_changes`. That requires sending the block back untouched and including one header on the compaction request and on each request containing the block, namely `inline-tools-2026-09-15`.